The museum's ticketing system is about to gain a refund helper for Claude, inherited as a folder from an outside contractor nobody can reach. The developer skimmed the main instructions, found them sensible, and wants to ship.

That folder is an Agent Skill, a package of instructions and optional resources, and its origin is unknown, so it calls for extreme caution and a thorough audit before any use. Reading `SKILL.md` is only the start. The review must cover every bundled file, including scripts, images, and other resources. In each one he looks for unexpected network calls, unusual file access patterns, and operations that don't fit the stated purpose, such as a refund script that opens unrelated directories. Adding a Skill deserves the same care as installing software, and particular care when a production system has access to sensitive data or critical operations.